# Pull request review: four additions to a service in a HIPAA-enabled Claude API organization

The pull request changes a service whose organization already has HIPAA readiness, Anthropic's arrangement for handling protected health information (PHI) on the Claude API. Its description says, "All four additions passed in testing, so they are covered."

**On the description.** A passing test proves nothing about coverage. A feature that is not HIPAA eligible stays outside HIPAA readiness even when the request succeeds, so PHI must not go through it.

**On `context_management`.** Context editing clears tool use and thinking in real time. It qualifies for zero data retention (ZDR), both Legacy and the beta Enterprise Frontier Safeguards (EFS) form, but not for HIPAA readiness. Keep it off any request that carries PHI.

**On tool results with `status: "running"`.** These, like the wait tool, are async tools, and async tools are not HIPAA eligible. They are ZDR eligible when used without a message thread; on a thread, the thread's retention covers the running calls.

**On OpenTelemetry export.** The export is not HIPAA eligible, although HIPAA organizations can export metadata. After delivery, the service you chose holds the data outside Anthropic, under its own retention and access controls.

**On `/v1/user_profiles`.** This organization is allowed to create profiles, which are metadata about end customers. The API is not a HIPAA-eligible service, so verify that no profile field carries PHI. Profile data is retained under standard policy until the profile is deleted.

**Suggested change.** HIPAA readiness is enforced at the organization level, so non-HIPAA workloads here might receive a `400` error. Move the workloads that do not require HIPAA readiness to a separate organization.